**One of our teams calls Claude through Microsoft Foundry and another through Claude Platform on AWS. Can they share tool definitions that ask for eager streaming, or will only one side have the feature?**

Both teams have it. The field `eager_input_streaming: true` on a user-defined tool turns on fine-grained tool streaming in a streaming request, meaning the tool's input is sent in fragments without server-side buffering or JSON validation. Microsoft Foundry offers that feature through the Messages API, marked Available for all models, and Claude Platform on AWS has the same status and model coverage. Neither team has to strip the field for availability reasons. Each client does need to accumulate the `partial_json` fragments and guard the parse, since the result can be partial or invalid JSON.